**Declared per request or declared on the agent?**

One function of yours can be exposed to Claude in two ways, and the product decides which applies. If the definition goes along with the API request and you answer with `tool_result` blocks, you are using the Messages API and its top-level `tools` parameter. If the definition belongs to the agent and calls show up as events, the product is Managed Agents: the declaration uses `type` `"custom"`, and the events to watch for are named `agent.custom_tool_use`.